**Q: New to this. We signed a Claude Enterprise deal through Anthropic's sales team. Do we load money in advance for usage?**

No. A sales-assisted Claude Enterprise plan bills usage monthly in arrears, meaning your team uses Claude first and pays afterward. Each month you receive an invoice that reflects what your organization actually consumed during that billing period. Buying credits ahead of time is how self-serve Enterprise plans work, not yours. These usage charges are separate from the seat fee, which is billed annually. If a usage invoice raises questions, the person to speak with is your Anthropic account manager.